**Keeping Claude's web searches on chosen sites**

Some applications built on the Claude API need Claude's internet searches to draw only on particular sites. The built-in web search tool supports this through its schema, the object that enables the tool. Listing nih.gov there, as in the Python below, restricts searches to that domain:

```python
web_search_schema = {"type": "web_search_20250305", "name": "web_search", "max_uses": 5, "allowed_domains": ["nih.gov"]}
```

The key responsible for the restriction is `allowed_domains`.